When a competitive map is finished, the user is to receive the report's path and a one-paragraph headline, unless they asked for the map itself, in which case the file's text goes to them word for word, with no reformatting. Completion is recorded by setting `"complete": true` in `waypoints/progress.json` without losing the existing `iteration_notes`. A request for changes returns `complete` to false until the changes are written. These closing instructions to Claude come from the asset-comps synthesis phase in the `anthropics/life-sciences` GitHub repository.